To show that trial arms start out comparable, a protocol needs a side-by-side summary of its participants. In Anthropic's clinical-trial-protocol skill (life-sciences repository), that summary has columns for Intervention Arm, Control Arm and Total, and it draws on everyone randomized, the ITT (intent-to-treat) population. Categorical items are given as n (%), and continuous ones as mean ± standard deviation plus median (range). Rows cover demographics, disease characteristics, prior treatments, baseline efficacy measures and baseline laboratory values. Section 9.4.5 names it Table 1, Baseline Characteristics by Treatment Arm.